**What exactly is a "memory" in a Claude API memory store, and which fields do I get back when I list them?**

A memory is a text document at a path inside a memory store. Its type name is `BetaManagedAgentsMemory`, and its `type` value is `"memory"`. The beta List Memories endpoint (`GET /v1/memory_stores/{memory_store_id}/memories`) returns it in this form:

```json
{
  "id": "mem_011CZkZ9X2dpNyB6YbtxvB6e",
  "content_sha256": "ba7936d94c84d948a2232088f78228f175df6a8353b2d5bc9228eee5794a0024",
  "content_size_bytes": 28,
  "created_at": "2026-03-15T10:00:00Z",
  "memory_store_id": "memstore_01Wf3kQ8tZxB2mVr7HcJ4aNd",
  "memory_version_id": "memver_011CZkZBJq5dWxk9fVLNcPht",
  "path": "/preferences/formatting.md",
  "type": "memory",
  "updated_at": "2026-03-15T10:00:00Z",
  "content": null
}
```

Besides `type`, the fields are `id`, `path`, `content`, `content_sha256`, `content_size_bytes`, `memory_store_id`, `memory_version_id`, `created_at` and `updated_at`. In this example `content` is `null` because the default view, `basic`, omits the text. Request `view=full` to include it.